Two tools, `lawvable_search_skills` and `lawvable_get_skill_manifest`, make up the tool list of a Claude marketplace plugin for legal work. That plugin is used to search a catalog of legal AI skills from inside Claude and to preview their practitioner-authored instructions. Although the tool names start with `lawvable_`, the plugin that provides them is listed as Lawve AI.